`textChunkLimit` and `chunkMode` control how the Claude Code Discord plugin splits long replies. `textChunkLimit` is the threshold at which a reply is split; its hard ceiling is 2000 characters, since Discord rejects anything longer. `chunkMode` picks the strategy: `length` cuts exactly at the limit, while `newline` prefers paragraph boundaries. In the plugin's `access.json`, the two keys can appear as follows:

```jsonc
"textChunkLimit": 2000,
"chunkMode": "newline"
```